**Q: FDE App's "help" is just a static how-to for the plugin, nothing specific to my company, yes?**

That describes only part of it. The listing for the FDE App plugin in the Claude marketplace gives the "help" component three jobs. Two of them are general: explaining what FDE App can do and explaining how to do something with it. The third is specific to the company, because help also says what to do next for that company. According to the listing, it draws on what the company's saved library holds and on the follow-ups that are due. The listing adds that help is meant for use when the user asks for help. Someone unsure of the next step for a company in FDE App would turn to this component.